A head of sales at a portfolio company wants to know which AI model would tidy up his pipeline. His customer records, though, sit in several spreadsheets that disagree with one another, and nobody can hand over a single reliable list.

The ai-readiness skill in the private-equity plugin of Anthropic's financial-services repository holds that the binding constraint, meaning the thing that actually limits progress, is almost always data, not models. When a company can't produce a clean customer list, AI isn't its first project. A data cleanup is, and the skill tells Claude to say so plainly.

This matches the first of the skill's three gate questions, which asks whether the company can produce a clean input for the use case without a 6-month data project first. A no on any gate marks the company Wait, with a note on what unblocks it.